Two kinds of background calls can be left over when an async tool loop on the Claude Messages API stops: those that finished without their result being sent, and those still working. Anthropic's Python tutorial handles the finished ones first, collecting their final results with `take_finished(0)`. Each call remaining in `running` then receives this block:

```python
{
    "type": "tool_result",
    "tool_use_id": tool_use_id,
    "content": f"{packages[tool_use_id]}: {stopped_text}",
    "status": "failed",
}
```

The content joins the package name to `stopped_text`, which reads "This tool call was stopped before it finished. Its outcome is unknown." Both steps belong to `end_running_calls()`.